A data analyst who writes a little JavaScript has Zoom events streaming into her console. Now she wants to replace the printing with her own logic, and she needs to know where that logic goes and what each incoming item contains.

In the Zoom plugin's WebSocket guide, from Anthropic's knowledge-work-plugins repository, the `ReconnectingWebSocket` example parses each incoming Zoom WebSocket message with `JSON.parse` and passes the resulting object to a method named `handleMessage(event)`:

```javascript
this.ws.on('message', (data) => {
  this.handleMessage(JSON.parse(data));
});
```

That method is meant to be overridden. Its default version reads two fields, `event.event` and `event.payload`, and logs them:

```javascript
handleMessage(event) {
  // Override this method to handle events
  console.log('Event:', event.event, event.payload);
}
```

She overrides `handleMessage` with her own code and reads the same two fields there. The token fetching and reconnection parts of the class stay as they are.